`show-pipeline-board` is the skill in the Sales Pipeline for GoHighLevel plugin that displays the GoHighLevel sales pipeline as a board. The board carries stages, deals, values and days in stage, meaning how long each deal has been in its current stage. The skill's description says to use it when someone asks to see their pipeline, deals, opportunities, stages or what is open.